The summary came back fine, yet the next Claude API turn fails validation with a 400 that treats `compaction` as an unexpected content block type. The likely cause is a missing beta header on that follow-up request, although the message never says so. On-demand compaction needs the header on each request that includes the block, beyond the one that asked for the summary. Forgetting it on the summarization request itself gives a clearer 400, stating that the `compaction` parameter requires it. The header value to add is `compact-2026-09-04`.